OpenRush, an SEO plugin in the Claude marketplace, reaches beyond public search results to the user's own Google data. Its listing states that Claude, when connected to OpenRush, can read three Google products: Google Search Console, Google Analytics and Google Ads. From these, Claude can read real clicks, sources, positions, spend and conversions.